**I assume a fresh plugin from plugin-dev's create-plugin workflow starts at version 0.1.0. Is that right, and what else is in the manifest?**

That's right. The plugin.json template in Phase 4 of `/plugin-dev:create-plugin`, from the plugin-dev plugin for Claude Code, looks like this:

```json
{
  "name": "plugin-name",
  "version": "0.1.0",
  "description": "[brief description]",
  "author": {
    "name": "[author from user or default]",
    "email": "[email or default]"
  }
}
```

Once the manifest is written, Claude creates a README.md template. It adds a .gitignore if one is needed, for example to cover `.claude/*.local.md`, and it initializes a git repo if it is creating a new directory.